Claude Opus 5.6 is the migration target for Claude Opus 4.6, and the two compare as follows, with prices per million tokens (MTok):

| | Claude Opus 4.6 | Claude Opus 5.6 |
| :---- | :---- | :---- |
| Base input / output | $5 / $25 | $4 / $20 |
| Reliable knowledge cutoff | May 2025 | October 2026 |
| Default effort (Claude API) | `high` | `medium` |
| Context window | 1M | 1M |
| Max output | 128K | 128K |

Default effort is the default value of the effort parameter.